At a museum, a script generates audio-guide text with Claude through the `anthropic` Python SDK 1.x. Its author put the line that redirects `httpx` to its fork `httpx2` inside a setup helper, called after several modules have loaded. He wonders whether that spot is safe, and whether running the line from two places does harm.

The line is `httpx2.alias_httpx()`, which makes `import httpx` and `import httpcore` resolve to `httpx2` and `httpcore2` across the process. Timing is strict: if either `httpx` or `httpcore` has already been imported, the call raises `RuntimeError`. For that reason it belongs at the very top of the application's entry point, ahead of those modules.

```python
# first lines of the entry point
import httpx2

httpx2.alias_httpx()
```

Repetition is harmless, because a second call is a no-op.